# How Features Age in the Model Context Protocol

The Model Context Protocol (MCP) specification gained a formal way to retire features in revision 2026-07-28. That revision adopted a feature lifecycle and deprecation policy, introduced through SEP-2596. SEPs are the numbered proposals that the specification's changes cite.

The policy defined three states that a feature can be in: Active, Deprecated, and Removed. It also set a minimum deprecation window of twelve months and created a registry of deprecated features.

Deprecated is the middle state. A feature in that state is still part of the specification, but it is scheduled for removal under the policy, and new implementations should not adopt it. Anyone who needs to know whether a feature is on its way out can consult the deprecated features registry, which tracks every feature that currently holds the Deprecated state.

The HTTP+SSE transport shows how an older deprecation was brought under the new rules. It had already been deprecated since protocol version `2025-03-26`, before the lifecycle policy existed. Revision 2026-07-28 reclassified it as Deprecated under that policy, again through SEP-2596. Clients and servers that still use HTTP+SSE should migrate to the Streamable HTTP transport.

The same revision formalized the process for the proposals themselves. Under SEP-1850, the SEP workflow became based on pull requests (PRs), with four elements:

- Proposals are markdown files kept in the `seps/` directory.
- A proposal's number is derived from its PR.
- Sponsors have defined responsibilities.
- A proposal's status is managed through PR labels.